**`.env.development` and `.env.production` for Zoom apps**

`.env.development` and `.env.production` are the two environment files shown in the testing guide of the Zoom plugin (knowledge-work-plugins repository, Anthropic). Each defines the same three variables, `ZOOM_CLIENT_ID`, `ZOOM_CLIENT_SECRET` and `ZOOM_ACCOUNT_ID`, with the values of either the development app or the production app. The values below are placeholders.

```javascript
// .env.development
ZOOM_CLIENT_ID=dev_client_id_here
ZOOM_CLIENT_SECRET=dev_secret_here
ZOOM_ACCOUNT_ID=dev_account_id

// .env.production
ZOOM_CLIENT_ID=prod_client_id_here
ZOOM_CLIENT_SECRET=prod_secret_here
ZOOM_ACCOUNT_ID=prod_account_id
```